Handling security flaws through a documented program and watching for abuse of the model are separate duties, and a constrained product at Specialized Access must cover both. Abuse detection rests on attributable logs of every Program Model invocation, kept 90 days or longer, and on a unique Approved End Customer identifier attached to each request. Without such identifiers, Anthropic may need to suspend model access for the entire offering rather than for one end customer. The Anthropic Cyber Defender Program Requirements (version 1.0, effective November 16, 2026) summarize these Cyber Verification Program duties as vulnerability management and misuse logging and monitoring.